Stopping a Claude Desktop device from moving to an organization that configures the app in the Admin Console can be done from the MDM (mobile device management) profile, by giving `deploymentMode` the value `3p` (third-party setup only) or `1p` (Claude.ai sign-in only). The same value stored in a user's own saved configuration stays editable by that user. Claude Desktop reads the key from version 4.16336.0 on.